A freelance programmer has an empty project folder, a client who wants Zoom user data on an internal dashboard, and one question: which packages to install first. He is following the Server-to-Server (S2S) OAuth with Redis example from the Zoom plugin, a partner-built Claude plugin in Anthropic's knowledge-work-plugins repository. The example installs all five Node.js dependencies in one command:

```bash
npm install express redis axios query-string dotenv
```

Each package has a job in the example's code. `express` runs the web app and its routes. `redis` supplies the client that caches the access token. `axios` sends the HTTP requests, both to Zoom's token endpoint and to the Zoom API. `query-string` turns the token request's fields into a form-encoded body, and `dotenv` is loaded at the top of `index.js` to read the project's `.env` settings.